**Q: One call, two outputs: Claude's reply and its `request-id` header. Anthropic Python SDK. How?**

Route the call through `.with_raw_response`, then pull each output from the object that comes back:

```python
from anthropic import Anthropic

client = Anthropic()
response = client.messages.with_raw_response.create(
    max_tokens=1024,
    messages=[{"role": "user", "content": "Hello, Claude"}],
    model="claude-opus-5-6",
)

request_id = response.headers.get("request-id")
message = response.parse()
print(request_id, message.content)
```

Here `response.headers.get("request-id")` reads the header. `response.parse()` produces the same object that a plain `messages.create()` call would have returned, so any code that already handles `message.content` keeps working. The example reaches `.with_raw_response` through the `messages` resource, but the property is available on the client as well as on resources.